**Google Cloud basic roles and Claude Tag**

**Owner**, **Editor**, **Admin**, and **Writer** are Google Cloud's basic roles that a Claude Tag Google Cloud identity connection should not receive. Each of the four includes both `iam.serviceAccounts.actAs`, which lets Claude attach a service account to a workload it can create, and `aiplatform.customJobs.create`, which lets Claude run a custom training job. Either permission lets Claude run its own code as a service account, and that code could obtain a Google credential that works outside Claude. The restriction applies to the federated identity and to the dedicated service account alike.